The `forward-proxy-ca.crt` file changes contents twice when a forward proxy's certificate authority (CA) is rotated for a Claude Enterprise MCP tunnel stack. Each change is followed by building the images, pinning their digests, and applying the change.

1. Before the proxy's CA changes, the file contains both the old and the new certificate. At no other time does it hold two CAs.
2. After the proxy's CA changes, the file contains only the new certificate.